Priya runs IT for a logistics firm, and a colleague mentions that Claude has started appearing in one of the company's Slack workspaces. She wants to confirm that the workspace was linked to their organization and see which one it was, without asking around in chat.

The Claude Compliance API activity feed records this. Its `slack_workspace_claimed` activity is recorded when a Slack workspace or a Slack Enterprise Grid organization is connected to the organization for Claude in Slack. Priya can filter the feed to that type:

```
GET /v1/compliance/activities?activity_types[]=slack_workspace_claimed
```

Each matching activity carries a `slack_team_id` string and an optional, nullable `scope` field, along with an `actor` and an optional `created_at`. A page can hold fewer than `limit` activities while `has_more` is `true`, so she keeps paging until `has_more` is `false`.